**Q: Nearly all my async tools are slow jobs. Are message threads still worth turning on?**

Likely not for that conversation. Message threads, a beta feature of the Claude Messages API enabled by the `thread` request field, keep a conversation on the server for a short time, expiring 5 minutes after the last request. A late result (the output of an async tool call that you deliver on a later request) that arrives after expiry gets a 404, and you must resend the full conversation anyway. When most of your late results would meet that fate, leave `thread` out and send the whole conversation on each request. Threads don't change pricing or rate limits, so what you give up is the smaller requests and the lower, steadier time to first token.